**The Claude Approvals check fails in several repositories at once**

If the **Claude Approvals** check starts failing across a GitHub organization's repositories, one possible cause is a broken shared policy file. An invalid file in the config repository makes the check fail elsewhere, and this happens even with `mode: observe` set, because organization policies need no switch to turn them on. The file to inspect is `.claude/approvals.yml` on the default branch of `claude-config`.